**I'm following the Claude Academy Vertex AI course and I keep mixing up `run_tool` and `run_tools`. Is one of them a typo?**

Both names are correct, and they are two separate Python functions in the tool-use code of the course on Claude with Google Cloud's Vertex AI.

`run_tools`, the plural, works on a whole message from Claude. It collects the `"tool_use"` blocks, which are the parts of the message in which Claude requests a tool call, and it calls `run_tool` for each one.

`run_tool`, the singular, handles one request. It takes `tool_name` and `tool_input`, calls the function that matches the name, and returns the result. When you add a tool such as `set_reminder`, the new case for its name goes in `run_tool`.